**Q: We handle month-end for a stack of clients. How much of the routine bookkeeping cycle does the Intuit Accountant Suite connector for Claude cover?**

It covers the cycle from incoming transactions through to the close. With the Intuit Accountant Suite connector, a firm can connect bank and card accounts, then categorize and match transactions as they arrive. Each account can be reconciled to its statement, and the firm can close the books. The connector also handles upkeep of the records behind those entries: it lets you keep every client's chart of accounts, products, customers and vendors clean and current. All of this applies to QuickBooks client books and is done from within Claude.